Resumable Messages pricing is the set of rules that determines how the requests of a single turn are billed. The feature, a Claude API beta with the header `resumption-2026-10-08`, lets a response pause at `max_tokens` or the server timeout and lets a later request resume it. One turn can therefore consist of an opening request plus resuming requests. The pricing rules cover that group of requests, so a developer estimating the cost of resumed turns should consult them directly.